**Project number, bucket name and region in Connect storage**

The **Connect storage** dialog in the Claude Console collects three values for a Google Cloud bucket used with Enterprise Frontier Safeguards (beta). The first is your project's number, which you enter, or check if the dialog has filled it in. The second is a new bucket name that's unlikely to be in use. The third is **Google Cloud region**, where you keep `us-east5` or select another. Once you click **Continue**, changing any of them requires deleting the storage destination, Anthropic's record of your bucket, and connecting it again.